**Q: After updating Claude Code, tool search seems to be off for our Vertex AI setup. Is that a bug?**

It was a deliberate change. Claude Code 2.1.119 (April 23, 2026) disabled tool search by default on Vertex AI. The reason was to avoid an unsupported beta header error on that platform.

Tool search wasn't removed from Vertex AI. It became opt-in, and the way to opt in is `ENABLE_TOOL_SEARCH`. Keep the reason for the default in mind before turning it on, since the unsupported beta header error is what the change was meant to prevent. The new default was announced for Vertex AI specifically.